**Is anything ever stored under zero data retention?**

Complying with law and combating misuse are the two cases in which Anthropic may still store prompts or responses for a customer with this arrangement. Outside those cases, customer prompts and responses for covered Claude API features are not stored at rest after the API response comes back. The arrangement that works this way is legacy zero data retention, written Legacy ZDR.